**Default network policies of `cma-sandboxes`**

The `cma-sandboxes` Helm chart, which runs one Claude Managed Agents (beta) sandbox per session on Kubernetes, installs network policies that govern egress, meaning outbound traffic from a sandbox. By default they allow the public IPv4 internet. They deny three things: private address ranges, the cloud metadata server, and whatever addresses you list in `egress.clusterCIDRs`. Reachable addresses matter for security, since an agent that has been prompt-injected can send the data it reads to any of them.